**Keeping an audit job's permissions small**

A job that only inspects Claude's Slack channel settings and Bundle attachments (a Bundle is a named set of access) can run on a single scope. In a Claude Enterprise organization using the beta Claude Tag API, put the Enterprise Admin API key from the prerequisites into the `ANTHROPIC_API_KEY` environment variable and, in Python, construct `anthropic.Anthropic()`. Nothing beyond `read:claude_tag` is needed for the audit.